# Change review: stopping organization-paid Claude Tag DMs on a Team plan

**Proposal.** "Slack members without a Claude account are DMing Claude Tag on our bill. I'll turn off **Enable Claude Tag in this workspace**. Channels should carry on as before. To test, I'll DM Claude myself from my connected account."

**Comment 1: the switch affects channels.** Turning it off, at the top of the **General** tab on the workspace's page, does stop those DMs from billing to the organization. Claude also stops responding in every channel that follows the switch. The same is true of **Respond in all channels** (or **Respond in channels**) on the **Slack** page, for a workspace that follows that page.

**Comment 2: the test proves nothing.** One-to-one DMs from members with a connected Claude account keep working when the switch is off. Have a member without an account send the DM. With the workspace switch off or the restriction toggle on, they should get a prompt to connect a Claude account. With **Allow direct messages** off, they would see "Your Claude admin has disabled sending direct messages to Claude." Neither reply bills the organization.

**Comment 3: consider the restriction toggle.** On Team it is **Restrict to your organization**, under **Access** on the **Advanced** tab of **Claude's access > Channels > Slack**, and an Owner turns it on. It stops these DMs, and members without a Claude account in the organization can't use Claude in channels either. It doesn't always require sign-in in Slack Connect channels on Team.

**Comment 4: the spend cap can be lowered.** The **Default spend limit** at `claude.ai/admin-settings/usage/claude-tag` stops each such member's DMs at its amount when it is below $50, and at 0 none of them bill to the organization. It also governs every channel without a limit of its own.